The file `report-structure.md` is a reference document inside the earnings-analysis skill of the earnings-reviewer agent plugin, in Anthropic's GitHub repository anthropics/financial-services. Its path is `plugins/agent-plugins/earnings-reviewer/skills/earnings-analysis/references/report-structure.md`. It lays out, page by page, the templates and formatting requirements for an earnings update report delivered as a DOCX (Word) file. The numbers in its tables are placeholders such as `$X,XXX` and `XX.X%`, not figures for any real company.